A chemist asks the lab-equipment assistant to spin down some samples, and Claude reports that no such function exists, although `Run_Rotor_Cycle` is in the catalog. The developer suspects the capital letters and starts lowercasing every name.

Casing isn't the cause: the regex variant of the Claude API's tool search tool, `tool_search_tool_regex_20251119`, matches case-insensitively. A miss means the pattern matched none of the four searched fields, which are the tool's name, description, argument names and argument descriptions.

Read the `pattern` from the `input` of the `server_tool_use` block, then test it in Python:

```python
import re
re.search(r"centrifuge", "Run_Rotor_Cycle", re.IGNORECASE)
```

This finds no match. Repeat the test with the description and each argument's name and description in place of the tool name. If "centrifuge" appears in none of them, adding that common keyword to the description gives the pattern something to match.